A managing partner at a mid-sized law firm hears that a colleague has been asking Claude about billable hours, and she wants to know which product in the Claude marketplace makes that possible. The listing she is looking for is PointOne, which appears under the tagline "Timekeeping and firm intelligence." PointOne describes itself as an AI-powered timekeeping and billing-compliance platform for law firms.

The listing offers a connector, meaning a link that gives Claude access to the signed-in user's PointOne workspace. It fits her question because time records and billing compliance are the platform's subject, and law firms are its audience. To get started, she opens the PointOne page at claude.com/marketplace/plugins/pointone and selects "Add to Claude," which opens in a new tab.